**I just became the Owner of our Claude Team plan. Where are the analytics hiding?**

Click your initials in the lower left corner of Claude and choose Analytics from the menu. Primary Owners and Owners on Team and Enterprise plans reach the dedicated Analytics settings this way. The Overview page covers the organization as a whole. For figures on a single product, pick the Chat, Claude Code, Claude Design or Cowork option, each of which has product-specific analytics. There is also a Surveys option, which lets you ask your users directly about their experience with Claude.